**I assumed one call would run my tool and hand me the answer. How many requests does a weather lookup take with adaptive thinking on Claude Opus 5.6?**

Two. In the first, Claude Opus 5.6 calls the tool and might think beforehand. The second resends the question, the unchanged assistant content (any `thinking` blocks included) and your results. With the Anthropic Python SDK, the same settings go in both:

```python
import anthropic

client = anthropic.Anthropic()

weather_tool = {
    "name": "get_weather",
    "description": "Get the current weather for a location.",
    "input_schema": {
        "type": "object",
        "properties": {"location": {"type": "string"}},
        "required": ["location"],
    },
}
question = {"role": "user", "content": "What's the weather in Paris?"}

response = client.messages.create(
    model="claude-opus-5-6",
    max_tokens=16000,
    thinking={"type": "adaptive", "display": "summarized"},
    tools=[weather_tool],
    messages=[question],
)

tool_results = [
    {"type": "tool_result", "tool_use_id": block.id, "content": "Current temperature: 72°F"}
    for block in response.content
    if block.type == "tool_use"
]

continuation = client.messages.create(
    model="claude-opus-5-6",
    max_tokens=16000,
    thinking={"type": "adaptive", "display": "summarized"},
    tools=[weather_tool],
    messages=[
        question,
        {"role": "assistant", "content": response.content},
        {"role": "user", "content": tool_results},
    ],
)

for block in continuation.content:
    if block.type == "text":
        print(block.text)
```

The final answer sits in the `text` blocks.